A data analyst at a logistics company keeps shipping routes in a graph database hosted on Ultipa Cloud. She spends much of her day working in Claude and wonders whether she could ask about those routes, check on the database and take care of backups without leaving the conversation.

The Claude marketplace has a listing that fits. Ultipa, found at claude.com/marketplace/plugins/ultipa, describes itself this way: "Manage Ultipa Cloud instances and run GQL graph queries, algorithms, backups, and metrics from Claude." An instance is one running database, and GQL is the query language used against the graph. For the analyst, that one description covers her route questions (queries and algorithms), her safety copies (backups) and her health checks (metrics). The listing page has an "Add to Claude" button for connecting it.